Connector content, meaning what Claude retrieves from a connected system such as Google Drive at the time of a request, becomes part of that conversation on Claude Team and Enterprise plans. It follows the conversation's rules. It isn't used for training by default, and it is kept under the same retention. Other staff see it only if the conversation is shared, and admins reach it only through routes such as the Primary Owner's data export. The connected service still handles the data under its own terms.